**The grader prompt's correctness standard**

The grader prompt in the Claude Cookbook recipe "Building evals" (March 3, 2024) is the text that instructs Claude to score an eval answer against a rubric, a description of what makes the answer right or wrong. Its standard is all-or-nothing, and one line of the prompt states it:

```text
An answer is correct if it entirely meets the rubric criteria, and is otherwise incorrect.
```

Under that rule, a response satisfying most of the criteria but missing one counts as incorrect.